Does a very long input, one that relies on all 1M tokens of context, need an opt-in on Claude Opus 5.6? It does not. The model serves its entire context window with no beta header on the Messages API request. A header sent for that purpose is therefore unnecessary, and code that carried one while running on Claude Opus 4.7 or Claude Opus 4.6 should stop sending it during the migration.